A sales-research agent mixes a custom CRM lookup with a tool that Claude runs on the server side. The developer's loop appends "Keep it brief" after every batch of results, and some requests now fail with a 400 error naming a tool that her code never executes.

On the Claude API, one assistant turn can call a client tool (run by your code) along with a server tool that has no result block yet. In that state, the user reply may hold `tool_result` blocks only. Adding text after the results ends the turn early. If Claude called the server tool directly, the request then fails with a 400 error identifying the unresolved server tool. Her loop should look for a `server_tool_use` block lacking a result, and when it finds one, send only the client results with the same `tools` array.